A running club wants race results turned into season standings by an AI worker that can install libraries while it works. The volunteer developer does not want to grant it open network access, and she needs to say so in Ruby.

Claude Managed Agents takes these settings in the `config` hash of `client.beta.environments.create`. Setting `type: "cloud"` makes it a cloud environment. Network settings go one level down, in a nested `networking` hash that has a `type` of its own:

```ruby
environment = client.beta.environments.create(
  name: "race-standings",
  config: {
    type: "cloud",
    networking: {type: "limited", allow_package_managers: true, allow_mcp_servers: true}
  }
)
```

In this example networking is `"limited"`, with package managers and MCP servers allowed through two boolean keys. Sessions then use the environment by passing `environment_id: environment.id`.